**Pre-launch checklist: loop controls for an unattended Claude Agent SDK agent**

The Claude Agent SDK runs its agent loop turn after turn without yielding control back to your code, so the controls need to be in place before a run begins.

**Find the settings in the right place.** Four things can be constrained: how many turns the loop takes, how much it costs, how deeply Claude reasons, and whether tools require approval before running. All of them are fields on `ClaudeAgentOptions` in Python and on `Options` in TypeScript.

**Treat the budget cap as a stopping point, not an exact ceiling.** Claude Code checks spend against `max_budget_usd` (Python) or `maxBudgetUsd` (TypeScript) after each model response arrives, since the cost is known only from the token usage that the API returns with the response. The response that hits the cap is allowed to finish and is included in `total_cost_usd`. Final spend may therefore pass the cap by up to one response's cost, plus anything that subagents still running at that moment spend before they stop. Choose a cap that leaves room for both amounts.

**Know what the turn limit does to queued input.** If the application uses streaming input, a message can still be waiting when a turn ends at the `max_turns` / `maxTurns` limit. That message stays in the queue and is left out of the turn's last model call. Claude Code opens a new turn for it, with the max-turns count starting over.

**Block forbidden tools outright.** Any tool named in `disallowed_tools` (Python) or `disallowedTools` (TypeScript) is blocked regardless of other settings, including the permission mode.